**Q: So if I give my Claude API agent the memory tool, it basically never forgets anything, right?**

Not quite. The memory tool lets an agent write notes to persistent external storage, such as files under `/memories`, so that it can track progress across tasks and sessions. It's lossless for whatever gets saved: a note comes back as it was written. The limit is selection. Memory is only as good as the agent's judgment about what to save, so a detail that the agent never wrote down isn't preserved there. It's worth experimenting with what you guide the model to write to `/memories`, since the right guidance varies by use case. Watch for stale notes as well if the underlying facts change.